Both kinds of Claude Admin API key, the Console Admin API key and the Enterprise Admin API key, share one replacement procedure. You create a new key, switch your program to it and check its calls, and delete the old key. The kind affects two details. Creation follows the steps for your type of organization, Claude Console or Claude Enterprise. Deletion happens on the Console's Admin keys page for a Console key, and on the API settings page in claude.ai for an Enterprise key.